**How do I describe a JSON format to Claude in plain prompt text? Use case: tagging customer feedback.**

Name every key, and put its allowed values or its type right beside it. A `User` prompt for feedback analysis can read:

```text
You're a Customer Insights AI. Analyze this feedback and output in JSON format with keys: "sentiment" (positive/negative/neutral), "key_issues" (list), and "action_items" (list of dicts with "team" and "task").
```

Each parenthesis does a specific job. For `"sentiment"` it lists three permitted values, for `"key_issues"` it gives a type, and for `"action_items"` it gives a type plus the two keys inside each entry. The feedback text follows the instruction. This is a prompting technique; for JSON that follows a schema, Claude Platform recommends the structured outputs feature unless you need more flexibility than a schema allows.